**Worked Example: Checking a Draft Against the Template**

Suppose a protocol writer has a draft built from the NIH/FDA clinical trial protocol template bundled with the clinical-trial-protocol skill in Anthropic's anthropics/healthcare GitHub repository. A colleague reviews two of its sections.

*Section 8.4.2, "Unanticipated Problem Reporting".* The draft says only that problems will be reported to the Institutional Review Board (IRB). The reviewer notes that this part of the template addresses investigators' responsibilities for reporting unanticipated problems (UPs), and that it asks for the reporting procedures together with their timeframes. The draft has no timeframes, so they must be added.

The reviewer then compares the draft with the template's example text, which is offered as a guide to customize. That example names a second recipient besides the reviewing IRB: the Data Coordinating Center (DCC)/lead principal investigator (PI). It also spells out the contents of a UP report:

- the protocol title and number, the PI's name, and the IRB project number
- a detailed description of the event, incident, experience or outcome
- the basis for determining that it represents a UP
- any changes to the protocol or other corrective actions, whether already taken or proposed

The writer decides to adopt this list.

*Section 9.1, "Statistical Hypotheses".* The draft says that the study will see whether the intervention works. The template asks for more: formal, testable null and alternative hypotheses for the primary endpoints and the key secondary endpoints. The reviewer asks the writer to state the type of comparison, for which the template's examples are superiority, equivalence or non-inferiority, and dose response. The writer must also give the time period over which each endpoint will be analyzed.

Even after these repairs, a protocol generated with the skill is preliminary, and the skill's README says that professional consultation is required.